Moving Claude Commerce Agents from one platform to another is a config change, because the runtimes extract nothing from a model id except its Claude version. The repository's guide warns that each platform writes ids in its own grammar, so they need checking against the target catalog. The strings to edit are `model` and `memory_model` in each role config, plus `analysis_model` in the merchant config. The SDK runtimes carry the model into their options, while manifests hold it under `model.id` in `agent.yaml`.